Every Monday, Devraj, a logistics analyst, opens a fresh chat with Claude and attaches the same glossary of warehouse terms and the same quarterly goals document before asking his real question. When he forgets, the answers use generic vocabulary that his team doesn't recognize.

He can stop re-uploading by creating a Claude project and adding those files as project knowledge. Project knowledge is the set of documents uploaded to a particular project. In every chat started inside that project, Claude automatically considers this knowledge alongside the prompt, so Devraj does not need to attach the files each time. With that context, Claude can give more informed, project-specific responses that align with his team's goals, terminology and background. For the glossary and goals to be used this way, he asks his questions in chats inside the project.